**Decision guide: diagnosing missing HD in Zoom web SDK video**

The troubleshooting table in the HD video resolution guide of the Zoom plugin for Claude (partner-built, in the anthropics/knowledge-work-plugins repository) maps each symptom to a cause and a fix. SharedArrayBuffer (SAB), which appears in several entries, is a browser feature that the guide says is required for sending 720p video.

**Is video stuck at 360p?** Two causes are possible. The container may be too small, in which case it should be resized to at least 1280×720. The SAB headers may instead be missing, and the fix is to add the COOP/COEP headers, which stand for Cross-Origin-Opener-Policy and Cross-Origin-Embedder-Policy:

```
Cross-Origin-Opener-Policy: same-origin
Cross-Origin-Embedder-Policy: require-corp
```

**Does 720p work while 1080p doesn't?** The guide attributes this to the rule that only one 1080p stream is allowed. Check the concurrent streams.

**Does HD work in development but fail in production?** The listed cause is different CORS headers between the two environments. Verify the headers that production sends.

**Is the failure in Safari?** The cause given is that SAB is not supported. Confirm that the Safari version is 15.2 or later.

In summary, a 360p ceiling points to container size or headers, a 1080p-only failure points to the stream count, a production-only failure points to CORS headers, and a Safari failure points to the browser version.